The manager-report skill of the Common Room plugin requires Claude to ask before creating a segment from a report list. Claude shows the proposed name, the record type and the count, and uses `commonroom_list_objects` to check whether a segment of that name already exists. Once the segment is built, Claude reports what was added and anything rejected, with the reason. It then offers a next step through the contact-actions skill: enrolling the segment's contacts or adding them to a call list.